Halfway through a budgeting conversation, an office manager named Aiko realizes she is about to attach several large files. She wants Claude to fetch the actions of her linked services on demand in this chat, without starting over. She remembers a setting called **Only when a chat needs them** but cannot find that wording in the chat.

The in-chat control for Claude's connector tools (the actions a linked service gives Claude) is **Tool access**. Aiko selects **+** in the message box, looks under **Connectors** or under **Plugins > Connectors** for **Tool access**, and picks an option.

The two options carry different names there than in the **Connectors in new chats** setting:

* **Load tools when needed** is the same as **Only when a chat needs them**
* **Tools already loaded** is the same as **At the start of every chat**

For more space for files, she selects **Load tools when needed**.